Broken output no longer stays in the context that Claude Code uses for another attempt after the model's tool call turns out to be malformed. It is dropped instead, and this holds on Bedrock, Vertex, and Foundry as well. Version 2.1.251 of Claude Code lists the behavior as an improvement to its malformed tool call retry.